**If the model × effort walk only chases cheaper Claude cells, where does a run on the frontier tier fit in?**

It serves as the declared quality probe. The walk moves across a grid of model tiers and effort levels and by design never fires the expensive corner, so the quality ceiling goes unmeasured unless you declare a run for that purpose. Replaying a measured ordinary-workload migration shows the split. The walk reaches the eventual winner in two cells: the entry cell passes at low effort, and the tier below passes at low effort once the prompt is clean. It then probes the next tier further down, which the real program never tried. The frontier-tier cell that the program did run fills the quality-probe role.